Lusha Talent Sourcing, a plugin in the Claude marketplace, includes three skills, each a named task with a description of when it should be used. They are keep-a-list-live, leadership-change-sourcing and source-movable-talent. The first reports what changed on a saved candidate list and works the list. The second finds people whose position changed because a senior leader above them left or was replaced. The third sources talent for an open position.